# Worked example: a first Claude Code report on the Team plan

An Owner on Claude for Teams enables contribution metrics (public beta) for repositories on github.com on Monday. Data typically arrives within 24 hours and then updates once a day, so she opens the Claude Code analytics dashboard on Tuesday. Had it said "Data processing in progress", she would have checked again in a few days, and then asked a GitHub admin to verify the Claude GitHub app installation if it stayed empty.

The dashboard offers her four kinds of material: usage metrics (lines of code accepted, suggestion accept rate, daily active users and sessions), GitHub-based contribution metrics, a leaderboard of top contributors, and CSV export of contribution data for custom reports.

She reads the three charts in turn.

1. **Total PRs per user** divides the PRs merged in a day by daily active users. A day with 30 merged PRs and 12 active users gives 2.5.
2. **PRs with Claude Code** sets each day's merged PRs with Claude Code against **All PRs**.
3. **Leaderboard** ranks the top 10 users by **All PRs** count and shows what percentage of each user's PRs involved Claude Code.

Wanting code volume as well, she selects the **Lines of code** view, which the **PRs with Claude Code** and **Leaderboard** charts both provide.

Finance then asks for tokens and estimated cost per developer. She exports the spend report from the organization's analytics settings, which lists token usage and estimated usage-credit spend per user and per model. Configuring OpenTelemetry export would also supply per-user token counts and cost estimates.